To get a transcript of a YouTube video or a whole playlist without setting up an API key, Claude users can look in the Claude marketplace for a plugin that works by extracting captions in the browser. Its listing sums it up as "free, no API key needed." The plugin is called YouTube Transcriber, and its page is claude.com/marketplace/plugins/youtube-transcriber.